**Forgot to set a budget when I created my deployment. Do I need to recreate the whole thing?**

No, update it. On a Claude Managed Agents scheduled deployment (beta, `managed-agents-2026-04-01`), the `budget` spending cap is accepted on both create and update. These rules differ from a session's: a deployment's budget is not create-only and has no one-way door. To add a $5 cap (`amount` is in cents), include this in the update:

```json
{ "budget": { "type": "limit", "max_list_cost": { "amount": "500", "currency": "USD" } } }
```

Sending `{"budget": null}` on update clears the cap, and a cleared budget can be added back later. Each change applies from the next fired session, while sessions already running keep the cap they were created with.